"Stop using your bucket" names the steps that end Anthropic's access to customer-owned storage in Enterprise Frontier Safeguards (EFS, in beta). You can remove that access on Amazon S3 or on Google Cloud Storage, and the steps must be carried out in order. The warning concerns Sealed Safety Data, the encrypted prompts, responses, and model reasoning: requests in the affected workspace may be refused until access is restored.